After a refactor, a library's book-recommendation service stopped reacting to the tracing variables set on its host. The refactor moved client creation into a configuration class that starts with `AnthropicOkHttpClient.builder()`, fills in settings by hand and never calls `.fromEnv()`.

That omission explains the symptom. In the Anthropic Java SDK, a client reads the OpenTelemetry environment variables only when it is built with `fromEnv()`. Any other client leaves them unread, however carefully they were exported.

Two forms bring the variables back, the direct factory method and the builder step:

```java
var client = AnthropicOkHttpClient.fromEnv();

var built = AnthropicOkHttpClient.builder().fromEnv().build();
```

If a variable still seems to have no effect, the JVM system properties are worth checking: `anthropic.openTelemetry`, `anthropic.openTelemetryTracesContentMode` and `anthropic.openTelemetryTracesMaxContentBytes` take precedence over the environment.